The IP Author plugin for Claude runs guided workflows, each aimed at one kind of patent research. Its marketplace listing names five of them: prior-art, freedom-to-operate, patent-landscape, evidence-of-use and SEP-essentiality. The plugin as a whole searches and analyzes IP Author's 183M-publication global patent corpus and US prosecution data, and the listing describes its results as research support, not legal opinions.